A systems engineer at an architecture studio is connecting a project-files tool with an OAuth client that a colleague registered last year. Reading the registration, she sees that the address to which the browser returns after sign-in is written with `localhost`, not with a numeric address.

Claude Desktop on 3P handles this with `oauth.callbackHost`. The setting belongs to an entry in `managedMcpServers`, the managed list of MCP servers, when the entry uses the organization's own OAuth client (Bring your own client). It accepts exactly two values, `127.0.0.1` and `localhost`. Use `localhost` only if the identity provider's registered redirect URI specifies it, as this one does:

```json
"oauth": {
  "clientId": "<client-id>",
  "authorizationServer": ["<issuer-url>"],
  "callbackHost": "localhost"
}
```

Had the registered redirect URI not specified `localhost`, she would have no reason to choose that value.